**A friend on Linux sent me the command she used to set up Claude Code. On my Windows PC it comes back with `'bash' is not recognized as the name of a cmdlet`. Should I go find bash somewhere?**

The fix is a different command. What your friend sent is the Claude Code installer for macOS and Linux, which pipes a script into `bash`, and this error is what you see when that installer is run on Windows. Windows has a PowerShell installer for Claude Code, and it's the one to use here:

```powershell
irm https://claude.ai/install.ps1 | iex
```

To make sure it worked, open a new terminal and run `claude --version`, which should print a version number.